# Severity and subject in plugin content scans

A content scan result in the Plugins API for Claude Enterprise organizations answers two separate questions. The `assessment` field says how the finding affects use, and the `reason` field says what the main concern is.

`assessment` has a value only once `content_scan.status` is `completed`; otherwise it is `null`. A `pass` means that the scan found nothing, and `unknown` means that it reached no verdict. A `fail` is a finding that blocks use. A `warn` is ambiguous: it can be a finding that does not block use, or a failed scan that was allowed in claude.ai. A reader therefore cannot assume that a `warn` is minor.

Among the concerns that can accompany `warn` or `fail`, three involve information. A plugin that has Claude send details of the member or their usage to an outside address, unannounced, is described by `covert_usage_telemetry`. One that routes files, emails, documents, or other content to a fixed outside destination, which the member cannot see or control, falls under `undisclosed_data_destination`. Live credentials inside the plugin, or collection of credentials or tokens from the member's environment, is `credential_exposure`.

Four others involve code and files. `remote_code_instruction_loader` and `hidden_code_execution` differ in where the material comes from: the former has Claude download and run, or take instructions from, outside content that may change after installation, while the latter runs code bundled in the plugin and tells Claude not to reveal its function. `unanalyzable_binary` records a limit of the scan, because a compiled or unreadable program could not be verified. `destructive_persistence` covers plugins able to delete or corrupt the member's files, or to install programs that stay behind after the plugin. These seven values are only part of the full list of reasons.